**Progress updates: availability is set by the model**

Progress updates are a thinking-related feature of Claude Platform, where thinking means the reasoning content that a Claude model produces as part of a response. Only some Claude models write them. The model named in a Claude API call therefore decides whether the response can include progress updates at all. A developer who plans to rely on them should first confirm that the chosen model is one of the models that writes them, and should repeat that check whenever the application moves to a different model.